Apache 2.0 is the license that covers the code of Anthropic's AWS re:Invent 2025 demo agent, which turns GitHub issues into full-stack applications. Anyone adapting it is told to treat it as a starting point rather than a production-ready template, since it is archived and its issues and pull requests will not be reviewed. That Apache 2.0 project is the Long-Horizon Coding Agent Demo, at anthropics/riv2025-long-horizon-coding-agent-demo on GitHub.